**A Claude Platform CLI command that Bedrock does not support**

With Amazon Bedrock selected, the Claude Platform CLI, `ant`, can send messages with `ant messages create`, run the `beta:bedrock:*` commands, and manage agents and memory stores with `ant apply`. The worker command is not available in that mode, so a script built around it cannot run against Bedrock. The unsupported command is `ant beta:worker`.